# Self-Test: Predict What Happens on the Host

Each exercise concerns a self-hosted Claude Managed Agents worker (beta) running sessions with memory stores, which are collections of memories mounted under `/mnt/memory`.

**1.** A Linux provisioning job runs `sudo mkdir -p /mnt/memory && sudo chown "$USER" /mnt/memory` as the worker's user. It then adds an empty `/mnt/memory/user-preferences`. A session attaches the store that mounts there.

*Answer:* The work item fails. The first command was the complete preparation. The worker rejects any existing object at a store's path, whether or not it has contents.

**2.** An operator finds that a store's directory has vanished after a session finished. Is something broken?

*Answer:* No. The worker creates the `mount_path` directory (`mountPath` in Java and PHP, `MountPath` in C# and Go) when it claims a session and removes it once it is done with that session. The lasting copy of each memory is in the store.

**3.** On a Mac, `cat -et /etc/synthetic.conf` prints `mnt^ISystem/Volumes/Data/mnt$`. Should the `mnt` entry be appended?

*Answer:* No. That output is the finished entry, with its tab displayed as `^I` and its line end as `$`.

**4.** On a second Mac, the same command prints a line that starts with `mnt` but points elsewhere.

*Answer:* Stop. Another piece of configuration already defines `/mnt` on that machine.

**5.** On a third Mac, the last line of the output lacks a trailing `$`.

*Answer:* Terminate it with `echo | sudo tee -a /etc/synthetic.conf` before adding the entry.

**6.** Your own program, with everything else in place, launches the worker. What must it pass along?

*Answer:* It must forward the work item's secret.